`send_as`, inside `inference.credentials`, names the header that carries a model gateway's key on calls from a self-hosted Claude Managed Agents server using the `gateway` provider. Omit it and the server sends `Authorization: Bearer <key>`. In this block for a gateway with one long-lived key, the key travels in `x-api-key`:

```yaml
inference:
  credentials:
    supplier: env
    env: { var: LLM_GATEWAY_KEY }
    send_as: { header: x-api-key }
```

The `env` line gives the name of the environment variable that holds the key. The key's value never goes in the settings file.